**A readable, branded spreadsheet**

To make rows easier to read, every other row is shaded light gray (#F8F9FA), and thin gray borders separate the cells. Row 1 holds the headers, set in bold white type against the brand's primary blue, and charts skip 3D effects and gradients. Claude receives these Excel instructions from the `applying-brand-guidelines` example skill in Anthropic's claude-cookbooks repository, which was written around the made-up Acme Corporation.